`ccr_agent_proxy_destination_created` is an activity type in the Compliance API activity feed, which is listed with GET `/v1/compliance/activities`. The activity records that a destination was created for the Claude Code agent proxy. A destination is a server to which a rule can send a session's allowed outbound requests, in place of the host that each request names. Two identifiers come with the record: `destination_id` is the new destination, in a form such as "apd_01HX...", and `profile_id` is the agent proxy profile that the destination belongs to, in a form such as "capp_01HX...".